**Seven skills and a connection to api.markifact.com**

Onboarding, account selection, audits, disapprovals, products, promotions and shipping, and reports each have their own skill in one Claude plugin for Google Merchant Center. In that order, the seven skills are getting-started, google-merchant-center, google-merchant-center-audit, google-merchant-center-disapprovals, google-merchant-center-products, google-merchant-center-promotions-shipping and google-merchant-center-reports. Alongside them comes a Markifact connector whose address is api.markifact.com. The plugin that bundles the connector and the skills is Google Merchant Center by Markifact.